**Telling users that sign-in is under way**

Olu is wrapping a TypeScript Agent SDK agent in a desktop app for his company's analysts. While the agent authenticates, the window shows nothing, and testers assume it has frozen. The message to watch for is `SDKAuthStatusMessage`, which has `type: "auth_status"` and is emitted during authentication flows.

Its `isAuthenticating` boolean can drive a spinner. `output` is an array of strings, and `error` is an optional string that he can surface when it is set. The message also includes `uuid` and `session_id`. Unlike the system messages for hooks and tasks, it has no `subtype`, so checking `type` is enough.

```typescript
import { query } from "@anthropic-ai/claude-agent-sdk";

for await (const message of query({ prompt: "Hello" })) {
  if (message.type === "auth_status") {
    console.log(message.isAuthenticating, message.output.join("\n"));
    if (message.error) console.error(message.error);
  }
}
```